A curriculum designer who codes a little has built a loop that requests a long lesson plan from the Claude API in 4096-token pieces and glues them together. The seams between pieces are awkward, and she wonders whether all the stitching is necessary.

On a current model it usually is not. The `max_tokens` parameter sets how long one response may be, and Claude Opus 5.5, Claude Sonnet 5.5, Claude Fable 5.1 and Claude Haiku 5.5 accept much larger values, up to 128K output tokens. She can raise `max_tokens` in her Python `client.messages.create` call, and a single request usually suffices for the whole plan.

Should a response still be cut off, she can follow with a new user turn such as "Continue exactly where you left off." Ending the request with an assistant message (a prefill) is not an option on these models, since they return a 400 error for it.